**A request can land on either install of a Claude Enterprise MCP tunnel**

Picture host A and host B serving one MCP tunnel. A session may start through A, and a later request for that session may come in through B. Two preparations follow from this. Give A and B identical routes, and make sure every MCP server behind the tunnel accepts requests for sessions that another install started. The component responsible is the tunnel client: whichever tunnel clients are connected, any of them can be the one that receives a request.